**Q: I was told Code Mode in Claude Code won't start if you have a mod that hooks tool calls, so I have to uninstall mine first. Still true?**

That advice is out of date. Claude Code 2.1.327, from November 17, 2026, changed Code Mode so that it no longer refuses to start when an installed mod hooks tool calls. The mod stopped being a reason for Code Mode to refuse, so you don't need to uninstall it for that purpose.

Administrators kept their control, however: an administrator can still keep Code Mode off in managed settings. If Code Mode remains unavailable after you update, ask your administrator whether managed settings turn it off.